**I assumed we had to be doing every habit from the Introduction to Claude Tag course before filling in the review checklist. We're maybe halfway. Should we wait?**

No, go ahead now. The team-habits checklist in the Claude Academy course "Introduction to Claude Tag" doesn't expect a full set of ticks, and it is fine not to have gotten to everything. Choose a channel, ideally the one where your team gives Claude the most work, and tick the habits that you and your teammates already practice with Claude there.

For the habits you haven't picked up, answer "no". Those answers are useful, since each one brings up one thing to try along with the lesson that covers it. You do need an answer on every row before the checklist builds its message for Claude.